**A token trip before each model call**

A seed catalog's garden advice agent works correctly, but traces show a visit to the company's token service ahead of every model call, even several times within one turn. The agent runs on a self-hosted Claude Managed Agents server that uses the `oauth_exchange` supplier, which exchanges a signed assertion at an OAuth token endpoint for a short-lived model gateway token.

The developer inspects two places. The first is the token endpoint's reply, which may include `expires_in`. The second is the token itself, which may carry an `exp` claim. Here both are absent. In that situation the server still sends the token to the gateway, which is why nothing fails, but it doesn't store the token and asks for another on every model call.

Either piece is enough for the server to store the token. The developer changes the endpoint so that its reply includes `expires_in`.